**Open scripts after a refusal or an error**

Scripts are the short programs that an agent writes to make its tool calls in a Claude Managed Agents (beta) session with async tools. They can stay open after the agent stops because of a model refusal or an error. Those open scripts can keep the session in the `running` state. A client has to handle this failure case, and a `running` status alone doesn't show that the agent is still working.